**Q: Threads, subagents, agent teams: are these three names for the same thing?**

They are three different Claude Code mechanisms. A subagent lives inside a single session. It handles a side task in a context window of its own and hands a summary back to that session. An agent team is one terminal session that launches teammate sessions to work on a single task. Threads belong to Projects (public beta): each is a complete session that Claude starts, and it reports back to the project conversation.

Threads and subagents also combine. Since a thread is a whole session, it can still call on subagents for its own side tasks.